A site reliability engineer logged in with an administrator profile before applying his Terraform configuration, yet the run does not appear to be using that login. He remembers that his shell startup file still exports an Anthropic key from an older project.

The Anthropic Terraform provider uses the environment variables `ANTHROPIC_API_KEY` and `ANTHROPIC_AUTH_TOKEN` first. If either one is set, it comes ahead of the profile. The provider's README therefore says to unset both when authenticating with a profile.

At his terminal, the sequence looks like this:

```sh
ant auth login --profile admin --scope org:admin
export ANTHROPIC_PROFILE=admin
unset ANTHROPIC_API_KEY ANTHROPIC_AUTH_TOKEN
```

The README's advice is written for profiles in general, so it also covers a workload identity federation profile used in a pipeline. With both variables cleared, he runs `terraform apply` again.